A plugin author named Devon is building a Claude Code plugin that talks to his newsroom's publishing service. It needs each editor's access token, and he doesn't want the token readable on screen as it is typed or sitting in `settings.json` beside ordinary preferences.

The fix is one field on the option. Values that a plugin asks users for are declared under `userConfig` in `.claude-plugin/plugin.json`, and an option holding a token or password should carry `"sensitive": true`:

```json
"userConfig": {
  "api_token": {
    "type": "string",
    "title": "API token",
    "required": true,
    "description": "Token for your team's API",
    "sensitive": true
  }
}
```

Two things change. The plugin's configuration dialog masks what the editor types, and Claude Code saves the value in its credential store rather than in `settings.json`.